**Q: My individual hook scripts pass their checks, but I'd like to try the whole flow with a realistic environment. How is that set up?**

The plugin-dev plugin's hook-development advanced reference (`anthropics/claude-plugins-official`) recommends integration tests, meaning scenarios that exercise the full hook workflow. Its example exports `CLAUDE_PROJECT_DIR` as a temporary test directory and `CLAUDE_PLUGIN_ROOT` as the current directory, then creates the test directory. It pipes an empty object, `{}`, into a SessionStart hook script and checks that the expected file, `/tmp/session-initialized`, now exists. The last step removes the test directory.

```bash
# integration-test.sh
#!/bin/bash

# Set up test environment
export CLAUDE_PROJECT_DIR="/tmp/test-project"
export CLAUDE_PLUGIN_ROOT="$(pwd)"
mkdir -p "$CLAUDE_PROJECT_DIR"

# Test SessionStart hook
echo '{}' | bash hooks/session-start.sh
if [ -f "/tmp/session-initialized" ]; then
  echo "✓ SessionStart hook works"
else
  echo "✗ SessionStart hook failed"
fi

# Clean up
rm -rf "$CLAUDE_PROJECT_DIR"
```